Two engineers at a Claude Enterprise publishing house schedule jobs for the same morning. Wen's job changes the installation default on each of the company's plugin marketplaces, while Olu's job creates and deletes other things through the Plugins API. Each assumes the job has its own allowance of requests.

In fact they share one. The Update Plugin Marketplace endpoint of the Claude API (`POST /v1/organizations/plugin_marketplaces/{marketplace_id}`) is limited to 60 requests per minute per organization, and every Plugins API request that creates, changes or deletes something counts toward that same limit. If Olu's job sends 40 such requests in a minute, Wen's has 20 left. They need to pace the jobs so that their combined total stays within 60, or run them at different times. The Plugins API is offered to Claude Enterprise organizations only, not to Claude Platform (Claude Console) organizations or those with HIPAA readiness enabled.